**Worked example: three failed bookings on one MCP server**

A company's MCP server lets Claude book meeting rooms for staff. Its `book_room` tool is built with version 2 of the MCP Python SDK, where a tool is a Python function and its error messages are written in the function body.

Before any messages are added, a failed call can produce only "Error executing tool book_room". From that line Claude can't tell a wrong ID from a room that is already taken or from a booking API outage, and each of those needs a different next step.

**Booking 1: room 612.** That number is the name on the door, not the ID. The developer imports `ToolError` and raises it inside the function decorated with `@mcp.tool()`:

```python
from mcp.server.mcpserver.exceptions import ToolError

@mcp.tool()
async def book_room(room_id: int, day: date, hour: int) -> dict[str, Any]:
    response = ...  # send the booking to the booking API
    if response.status_code == 404:  # no room has this ID
        raise ToolError(
            f"No room has the ID {room_id}. "
            "Call find_available_rooms to look up the room's ID."
        )
    ...
```

Claude can now call `find_available_rooms`, the tool that lists available rooms' names and IDs, find the ID 17, and call `book_room` again.

**Booking 2: 2 p.m.** The call arrives with `hour` set to 2, while the tool expects 14. This mistake is Claude's to repair, so the message explains the correction: "Rooms can't be booked at 2 a.m. Use a 24-hour clock, such as 14 for 2 p.m."

**Booking 3: a holiday.** Picking a replacement date is the staff member's decision, so the message sends Claude back to that person: "The office is closed on January 1. Ask the staff member to choose another day."